The operations lead at a family investment office keeps an inventory of what each add-on to Claude can do, and he needs the exact names of the functions that a financial data add-on would bring in. For Daloopa, the connector on the Claude marketplace that supplies financial fundamental data and KPIs (key performance indicators) with hyperlinks, the listing names three tools:

- `discover_companies`
- `discover_company_series`
- `get_company_fundamentals`

His inventory entry for Daloopa therefore has three rows, each spelled in lowercase with underscores. Two of the names begin with `discover_` and one begins with `get_`. The first uses the plural `companies`, while the other two use the singular `company`, a difference worth copying exactly. The connector itself is added through the "Add to Claude" link on Daloopa's marketplace page.